**Q: I'm about to modify `bedrock_entrypoint.py` in Anthropic's riv2025-long-horizon-coding-agent-demo. Any known Python traps in that file?**

One is documented. The repository's CLAUDE.md warns that JSON braces inside Python f-strings in `bedrock_entrypoint.py` must be double-escaped, written as `{{` and `}}`. It notes that this has been a source of bugs in the SSM parameter instructions.

That file is the main orchestrator: it clones the repo, reads `PROJECT_NAME`, resolves the build plan path and spawns `claude_code.py` as a subprocess. Edits to it require rebuilding and pushing the Docker image. The repository was built for the AWS re:Invent 2025 demo and is archived, so no further bug fixes will be made.